**Q: Is there any kind of tool I can touch in the `tools` array once Claude Fable 5.2 has started thinking in a conversation?**

One kind: a deferred tool, which is the single exception. For every other tool, an addition, a change, or a removal in `tools` invalidates the thinking the conversation already holds. This applies to all Claude API models with preserved thinking, where thinking remains valid only if what preceded it is sent unchanged. Claude Fable 5.2 is one of them.

The reason is order. `tools` sits ahead of all the thinking in the conversation, so a difference there reaches everything. The edit can be tiny: rewording a single sentence of a description is enough. The request then fails the prefix check and can come back as a 400 error.